Whether a draft rebalance put tax-advantaged accounts first is recorded with one of two answers, "yes" or "the household has none". That line, labelled "Tax-advantaged accounts first", accompanies the plan table and totals that Step 4 of the portfolio-rebalance-review skill produces. Together they make up "Draft Rebalance Plan" in the drift-analysis template of Claude for Financial Advisors, Anthropic's plugin for advisors, and they are written only for a full rebalance prep.